**Decision guide: will a Claude Home Screen widget suit your idea?**

Claude can build custom Home Screen widgets for iPhone, iPad, and Android. These questions reflect the beta as Anthropic described it on December 14, 2026.

**Does the idea resemble something Anthropic showed?** Its four examples were a meeting prep widget with a join button, a launch countdown with remaining tasks, an Android store orders widget that accepts questions for Claude, and a retro scoreboard for pickleball wins and losses. You can reuse the prompts, though your widget may look different.

**How many apps does it need?** A widget can use one app you have connected to Claude, or websites you approve. Claude usually asks permission first, since some widgets need access to your apps or other information.

**Does it rely on a health or finance connector?** Most of those were not supported at announcement.

**Do you want to scroll a list, type into the widget, or match your wallpaper?** Anthropic listed those abilities for Android.

**Do you plan to share it?** Sharing widgets was not yet possible.

**Can your plan absorb the usage?** Creating widgets counts toward your plan's usage limits. So does each request a widget sends to Claude, including while the Claude app is closed. Beyond the limit, widgets use your usage credits if you have turned them on.

**Does it need to be right immediately?** Anthropic warned that, with widgets in beta, Claude may not get one right on the first try. You can ask Claude for changes.